If a Claude service or feature is unavailable in a Claude for Education account, the functionality may have been limited on purpose. Users of this Anthropic product get the set of services and features chosen for them, and some functionality can be restricted. The party that makes those decisions is the user's organization, meaning their university.